Very short answers are not followed by prompt suggestions under the default settings, because the cutoff is `80` and any answer shorter than that is passed over. Raising the number means more answers fall below the cutoff, and lowering it means fewer do. The setting that holds this number is `minAnswerChars`, an option of the next-steps plugin in anthropics/claude-plugins-community.